Every time the finance team updates its shared add-ons, Jonas walks from desk to desk helping people install them in Claude Desktop. His organization already runs a bootstrap server, an HTTPS endpoint that authenticates each user and returns their configuration as JSON, and it can deliver organization plugins and skills over the network. Jonas returns the `allowedPluginMarketplaces` key in the bootstrap response. The other route is the filesystem: organization plugins and skills can be deployed through the `org-plugins/` directory. With the network route, a marketplace entry that names a local command or helper can require consent. In that case the app opens an **Apply settings from your organization?** dialog and applies none of the response until the user clicks **Allow**.